**Q: Big multi-part question for Claude on Databricks. Just send it, or is there a better way?**

Ask Claude for a plan first, then review its proposed approach. Complex analyses with Claude's Databricks integration may require multiple steps. A deal valuation, for example, might involve a Genie query (plain English translated to SQL) for market comparables, a call to one of your organization's Unity Catalog functions, a semantic search of documents with AI Search, and a final synthesis. You could state your question and add, "Give me your plan before you start." Reading the plan lets you see which data, functions, and indexes Claude intends to use before the analysis proceeds.